**Q: I started a Claude Code session in Code Mode on my Claude subscription. Tomorrow I'd like to pick it up on our Amazon Bedrock setup, maybe with Code Mode off. Will that work?**

Both parts of that plan are blocked. Code Mode is the experimental Claude Code feature in which Claude writes JavaScript that makes its tool calls, and a Code Mode session can be resumed only with Code Mode on. Separately, once such a session has run with a Claude subscription or a Console account, you can't resume it on a cloud provider such as Amazon Bedrock. Yours has already run on a subscription, so Bedrock is ruled out for it.